**Which models can a customer-paid request use?**

The answer depends on your organization's model access, because a request that a customer pays for is still processed inside your Claude organization. Your service tier, usage tier, and rate limits apply for the same reason, and so do your encryption keys and data retention. Marking the request for the customer changes the account that Anthropic charges and leaves those settings as yours. That split is built into Linked billing, the beta capability of Claude Platform OAuth for charging Claude API usage in your product to linked customers.